**Deny-first precedence over PreToolUse hooks**

Deny-first precedence in Claude Code still holds when a PreToolUse hook (a custom shell command that runs before the permission prompt) has given a decision. Claude Code evaluates deny and ask rules whatever the hook returns. A matching deny rule blocks the call, including a deny rule set in managed settings. A matching ask rule still shows its prompt when the hook returned `"allow"` or `"ask"`. This precedence covers hooks defined in settings files and hooks in a plugin's `hooks/hooks.json`.